Someone checking the status of the API goes to status.anthropic.com, someone looking for documentation goes to docs.claude.com, and someone wanting the Discord community goes to anthropic.com/discord. These are the three help resources that the Issue & Contribution Guidelines of the Claude Cookbooks repository, anthropics/claude-cookbooks on GitHub, give to contributors under the heading Getting Help.